A developer sets out to make a Claude API workload faster and learns from the eval that what runs today doesn't reach the required quality. Speed comparisons against that setup are no longer the opening task. A configuration of model, effort and thinking that does clear the quality bar has to be found first, and it takes over as the reference for all later passes. A measured latency search settles this case in advance as "a baseline that fails the bar".